A user of a Model Context Protocol (MCP) SDK has filed a careful report about a glitch that appears only with an unusual combination of settings almost nobody uses. Another has asked for slightly prettier log output. Henrik, a part-time maintainer, wants to keep both open without suggesting they are pressing, and he has been jotting "low" in their titles.

MCP SDK repositories must use a shared set of priority labels under the SDK tier rules, and the lowest of the four is `P3`, for nice-to-haves and rare edge cases. The unusual glitch is a rare edge case and the logging request is a nice-to-have, so both fit. Henrik confirms that each is actionable, since priority labels are applied only then, removes the note from the titles and adds `P3`.